`claude.ai` serves three purposes for Claude Desktop: sign-in, the Claude Desktop interface, and the organization's settings. `api.anthropic.com` handles Claude API requests and update checks, and it provides the status that tells Claude Desktop the HIPAA configuration is on. Administrators who prepare computers for Cowork (local mode) in a Claude Enterprise organization with the HIPAA configuration allow both hosts, along with `downloads.claude.ai`, through their proxy and firewall over HTTPS on port 443.